A university's platform team runs a cleanup job each term that removes retired teaching plugins from the library marketplace of its Claude Enterprise organization. The job logs each request as done without checking the reply, and this term several retired plugins still show up in the inventory.

The job uses this Plugins API call:

```
DELETE /v1/organizations/plugins/{plugin_id}
```

When the organization's customer-managed encryption key (a key that it controls itself) is unavailable, deleting a plugin in the library marketplace can return `400 cmek_key_disabled`. In that case the plugin is not deleted. Its skills must first be withdrawn from claude.ai, and the withdrawal needs the key.

The job should check each response, keep plugins that returned `cmek_key_disabled` on its to-do list, and send the delete again after the key is restored. Listing plugins afterward confirms the outcome, because a deleted plugin is absent from the next list.